The team behind a flashcard app has three integration jobs. Timing code is copied around every backend call to Claude. The Swift client is written against Apple's Foundation Models framework. And an old evaluation harness uses the OpenAI SDK.

SDK middleware fixes the copying. It is a hook in the Anthropic SDKs that runs your code before each request is sent and after its response is received, so the timer lives in one place.

For the client, Apple Foundation Models is a Swift package that makes Claude available as a language model in that framework.

For the harness, OpenAI SDK compatibility is a layer that lets you call the Claude API with the OpenAI SDK. It is meant for testing and comparing models, which describes the harness. The Swift package and the compatibility layer are both Messages API features.